**Q: Wildcard or per-host names? Issuing my own server certificate for a Claude Enterprise MCP tunnel.**

Either works. With the "Your own server certificate" option, take the domain from the tunnel's page and name one of these in the certificate: the wildcard `*.<your-tunnel-domain>`, or each route's hostname, such as `docs.abc123.tunnel.anthropic.com` for a route named `docs`.

Create a self-signed root certificate authority (CA) dedicated to the tunnel, meeting all the CA certificate requirements, and save it as `ca.crt`. Issue `tls.crt` and `tls.key` directly from that CA, meeting all the server certificate requirements, and add the CA to the tunnel with an Owner.

If a CA you created for this option is already active on the tunnel, use its `ca.crt` and skip creating and adding another, because a new CA takes one of the tunnel's two places.